**The `api_key_id` path parameter**

`api_key_id` is the only path parameter of the Claude API's beta Revoke API Key endpoint, which turns a key off permanently. It is a string holding the ID of the API key to revoke, and it fills the placeholder in `/v1/organizations/api_keys/{api_key_id}/revoke`. An example ID looks like `apikey_01BcDeFgHjKmNpQrStUvWxYz`, which gives this request line:

```
POST /v1/organizations/api_keys/apikey_01BcDeFgHjKmNpQrStUvWxYz/revoke
```